**Q: Every request we send to the Claude API includes the same long reference document. Are we paying full price to process it again and again, and can we avoid that?**

Prompt caching on the Claude Platform addresses this case. It stores content that gets reused across requests, so the model doesn't reprocess it every time. Anthropic's August 2026 cost guide recommends turning it on if you send the same reference material with every call. A cache hit, meaning a request that reuses stored content, costs a fraction of the normal input rate; the exact price differs by model, so no single figure applies to all of them. The discount for batch processing also stacks with caching.